Kwame supports a library's catalog team. Their browser automation opens pages for many book records, and he needs ways to see what is open, start a fresh page, and shut the finished ones.

Three tools in the Claude Messages API browser toolset cover these jobs. The `list_tabs` tool lists all open tabs and gives each tab's tab_id, title and URL. The `new_tab` tool opens a new empty tab and returns its tab_id. The `close_tab` tool closes the tab with the given `tab_id`, a string that names the tab to close.

For cleanup, the `list_tabs` result shows which title and URL belong to a finished record, and its tab_id goes into the `close_tab` input. The identifier below is an example value:

```json
{ "tab_id": "record_tab" }
```